A quality tester counts four downloaded parts for one table, notices that their file extensions differ in letter case, and worries that half the data could be missed on load. The table is `ptp` in the fraud-detection skill of Anthropic's anthropics/healthcare repository, whose detectors check NCCI PTP edits.

The upstream data is tab-delimited, carries a 6-row banner header, and ships as 4 files: two end in `.TXT` and two in `.txt`. The skill's ingest settings cover each quirk:

```
glob:"*.[tT][xX][tT]"
opts:{skip:6, delim:'\t', columns:{…}}
```

The glob matches either case of the extension, `skip:6` passes over the banner, and `delim:'\t'` splits fields on tabs. Timing matters too. The skill ingests only on the fourth file, f4, so that all parts are present when the table is built.